**Marketplaces added by direct URL to `marketplace.json`**

Adding a Claude Code plugin marketplace from a direct URL to its `marketplace.json` makes Claude Code download that one file and nothing else. No plugin files exist locally, so an entry with a relative path has nothing to name and the plugin doesn't install or load. To fix it, ask the marketplace author to use another plugin source, or add the marketplace from its git repository instead of the URL.